When several service instances handle the same end customer and each one registers that customer with the Claude API, the customer ends up with multiple user profiles, because every create call produces a new one. Each end customer is meant to have just one. The fix is a single stored value: save the `id` from the create response on the customer record, and have all instances look it up there.